**I'm moving a Claude API client to Go. Where are the exception classes for each kind of failure?**

There aren't any. Anthropic's Go SDK has exactly one error type, `*anthropic.Error`, and you tell failures apart by comparing its fields. Declare a variable of that type and let `errors.As()` fill it in:

```go
var apierr *anthropic.Error
if errors.As(err, &apierr) {
	// the API sent an error response
} else if err != nil {
	// connection failure, client timeout, or drop in mid-stream
}
```

When you stream, an error event sent inside the stream is found with `errors.As(stream.Err(), &apierr)`. If `err` isn't `nil` and `errors.As()` doesn't match, you're looking at a transport problem: the connection failed, the SDK stopped waiting (a client timeout), or the connection dropped partway through a stream.